**Q: Our team is tired of reviewing every attempt an agent makes. What kinds of work is the outcomes feature in Claude Managed Agents suited to, and does it only handle checklist-style requirements?**

A: It handles more than checklists. Outcomes lets you write a rubric that sets the bar, which might be a structural framework, a presentation standard, or a set of requirements. Agents check their work against that bar and self-correct until the output is good enough, without a human reviewing each attempt. Anthropic says outcomes is particularly useful for tasks that require attention to detail and exhaustive coverage. It also says the feature works for subjective quality, such as whether copy matches a brand voice or a design follows visual guidelines.